For a new hire who needs a checklist and a plan for the first week, an HR team using Claude can type /onboarding in a chat. When the need is to locate a company policy and have it explained in plain language, the one to type is /policy-lookup. Each is a skill, meaning saved instructions for a single task, and both arrive with the Human Resources plugin, which has to be added first.